Structural questions in an architecture firm's assistant are passed to a second model for advice through the advisor tool. When the developer adds slow load simulations that report back later, the Claude Messages API returns the 400 error `cannot be used as an advisor in a request that uses async tools`.

The request now uses async tools, meaning that it has the wait tool, a running result, or a late result. The model set in the advisor tool's `model` field doesn't support them.

There are two ways out. Set that `model` to an advisor model that supports async tools, or remove the advisor tool from `tools`. In an ongoing conversation, both carry a risk: if `messages` have thinking blocks, either change can fail the prefix check. Removing the advisor tool comes with additional conditions of its own, which need checking before choosing that option.